**Can an admin switch off batch jobs for one team's role on Claude Platform on AWS? Which actions have to be denied?**

Yes. Add an IAM `Deny` statement to that role's policy, covering three batch actions on `"Resource": "*"`:

```json
{
  "Effect": "Deny",
  "Action": [
    "aws-external-anthropic:CreateBatchInference",
    "aws-external-anthropic:GetBatchInference",
    "aws-external-anthropic:ListBatchInferences"
  ],
  "Resource": "*"
}
```

Know the reach of `GetBatchInference` before you apply it. That one action authorizes both the batch metadata route and the batch results route, so the role loses both reads: it can't look up a batch's metadata, and it can't fetch the results. Real-time inference uses a different action, `aws-external-anthropic:CreateInference`, which this statement leaves alone.